"AI Fluency for educators", offered on Claude Academy, is the result of a long partnership between Anthropic and two professors: Rick Dakan of Ringling College of Art and Design and Joseph Feller of University College Cork. It is based on The AI Fluency Framework by Dakan and Feller. Ireland's Higher Education Authority supported the work in part, through the National Forum for the Enhancement of Teaching and Learning.